What happens to three hundred film studios if one of them misuses a subtitle-translation service? The service's lead developer worries about this, and his current defense is skimming request logs by hand each morning.

His worry is well founded. The Claude API ties each request to the calling organization, so all the studios' requests count as his organization's traffic. One studio's usage can therefore lead to a restriction or a ban on the whole organization.

The Claude API's user profiles address this shared risk. He creates a user profile for each studio, since each is an end customer using Claude through his product, and sends the profile's ID on every request made for that studio. Anthropic can then tell the studios apart, and a restriction or ban can apply to one user profile instead of the entire organization.